**Where a pasted API key ends up**

Mei, a data engineer, sets up Claude Desktop on third-party (3P) on her own workstation. She has an API key for her provider and hesitates to paste it into the app, expecting it to sit in a readable text file. She considers keeping it in a note and re-entering it each time.

The app handles this for her. Claude Desktop on 3P encrypts some credentials with the operating system's secure storage. API keys saved from the in-app configuration window are one example, and the OAuth tokens of managed MCP servers are another. API keys in the `configLibrary/` files are encrypted where the app can use the device's secure storage.

Mei saves the key from the configuration window. The encryption covers some credentials only. Conversations, settings, and the rest of the locally applied configuration stay unencrypted and depend on full-disk encryption.